`google-cloud` and `google_cloud` differ by one character and name two different things in the Anthropic Rust SDK (beta). The hyphenated form is the Cargo feature, the optional crate part that adds a client for Claude Models on Google Cloud (Anthropic managed). The underscored form is that platform's module under `anthropic::platforms`.

```bash
cargo add anthropic --features google-cloud
```

```rust
use anthropic::platforms::google_cloud;
```

The Google-managed offering is a separate case: its feature and its module are both called `vertex`.